**Q: We inherited a service pinned to `code_execution_20250522`. What would each later version of the Claude code execution tool get us?**

You're on the legacy version, which supports only Python. The later versions on the Claude API differ as follows:

- `code_execution_20250825` adds Bash and file operations.
- `code_execution_20260120` adds programmatic tool calling from within the sandbox.
- `code_execution_20260521` discloses the per-cell time limit in the tool description.

The two 2026 versions are capability-keyed, which means they and their predecessors are current, and you adopt one when you need what it adds. The three later versions are server tools that run on Anthropic's infrastructure and need no beta header. Before you change the `type` string, confirm that your model supports the version, since model support varies.